Before a build job sends a new plugin to a Claude Enterprise organization, two checks head off common rejections. Confirm that the request body is no larger than 200 MB, and confirm that the content follows the Plugins API's upload requirements. Missing the first check leads `POST /v1/organizations/plugins` to respond with `413`, while an upload that violates the requirements is turned away with `400`.